A designer at a recipe startup reviews the team's meal-planner widget in Claude and says it looks like a box pasted into the chat. Testers who prefer dark screens also see hard-coded light colors. The developer, Tomás, considers adding his own light/dark switch and picking colors by eye.

Because the widget is an MCP App, which Claude renders in a sandboxed iframe, a simpler route exists. Tomás leaves the app's background transparent and styles text and borders with the host's style variables, which are CSS custom properties that Claude passes to the widget in `hostContext.styles.variables`, in families such as `--color-text-*` and `--color-border-*`. Styled this way, the planner looks like part of the conversation rather than an embedded box, and it follows the user's light or dark mode automatically, so matching the host needs no separate switch.